**What is `/mnt/session/outputs/` for? I keep seeing it in Claude agent examples.**

That directory is how agent-written files leave the sandbox in Claude Managed Agents (beta). Whatever the agent saves there becomes available through the Files API, tied to the session that produced it, where you can list it and download it. Filtering with `scope_id` needs the `managed-agents-2026-04-01` beta header. Using the Python SDK:

```python
files = client.beta.files.list(
    scope_id="sesn_abc123",
    betas=["managed-agents-2026-04-01"],
)
content = client.files.download(files.data[0].id)
content.write_to_file("output.txt")
```

Timing has a small lag: a file is listed shortly after the agent finishes writing it, at times a few seconds after the session goes idle. A file that shows up in the list has finished uploading.